# Handover note: looking after our Managed Agents environments

Since you are taking over the Go service that runs Claude Managed Agents (beta, Anthropic Go SDK), here is what I know about environments. An environment is an object with an ID such as `env_...`, and a session refers to it through `EnvironmentID` when the session is created.

To see what exists, list first and then fetch one by ID. The single-item method in Go is called `Get`:

```go
environments, err := client.Beta.Environments.List(ctx, anthropic.BetaEnvironmentListParams{})
if err != nil {
    panic(err)
}

env, err := client.Beta.Environments.Get(ctx, environment.ID, anthropic.BetaEnvironmentGetParams{})
if err != nil {
    panic(err)
}
```

Sooner or later someone will ask you to retire an environment while agents are still working in it. Reach for `Archive` in that situation. The environment turns read-only, and the sessions that already exist carry on:

```go
_, err = client.Beta.Environments.Archive(ctx, environment.ID, anthropic.BetaEnvironmentArchiveParams{})
```

`Delete` has a precondition that `Archive` lacks. It works only if no sessions reference the environment, so it is the wrong tool for one that is still in use:

```go
_, err = client.Beta.Environments.Delete(ctx, environment.ID, anthropic.BetaEnvironmentDeleteParams{})
```

When a ticket says "remove that run", check whether it means the session or the environment, because these are two calls on two services. A session is removed under `Sessions`, with the session's ID and its own params type:

```go
_, err = client.Beta.Sessions.Delete(ctx, session.ID, anthropic.BetaSessionDeleteParams{})
```

Each of these calls returns an error as its second value. Our code checks it every time, including on the calls whose first return value we discard with `_`.